**The BioRender connector for Claude**

BioRender maintains a library of scientific figure templates, and its connector (also called an integration) brings that library into a conversation with Claude. The integration depends on Claude's ability to use remote connectors.

Once connected, it does three kinds of work. It searches BioRender's scientific template library. It finds BioRender files that belong to the user or have been shared with them. It also drafts new figures, and a draft can begin from a written description, a sketch, or an existing template.

The templates are professionally designed and cover many scientific settings: meetings, presentations, research posters, grant applications, publications, patient material and internal workflows, among others. The visual assets are curated by medical illustrators and updated regularly. A scientist preparing a poster, a proposal figure or a journal graphical abstract can therefore look for content by telling Claude what the figure needs to show.

Access is tied to a BioRender account. Every BioRender user with an active account is eligible, and each must log in with their BioRender credentials to authenticate the connection. After that login, the user can search the templates and their own files directly. One exception delays this in some workplaces, where an admin has to turn BioRender on before it can be used.

Readers who need more on access or on how the integration works technically will find both in BioRender's MCP Server Documentation.